**Q: I do academic research and my experiments were all run on Claude Opus 4.1. I heard researchers can still ask to use it even though it's been shut off. True?**

Yes. When Anthropic announced the retirement of Claude Opus 4.1 on Aug 5, 2026, it said that researchers can request ongoing access through the External Researcher Access Program. That access is something you have to request: ordinary requests to the model ID `claude-opus-4-1-20250805` on the Claude API now return an error. The program route was offered to researchers specifically. For applications still calling the retired model, Anthropic said a different model ID is needed and recommended Claude Opus 5.